# Specification: a lint script for code targeting Claude Fable 5.2

This script searches a Python codebase that is moving Messages API calls from Claude Opus 5 to `claude-fable-5-2`. Each match needs human review, because plain text search also finds unrelated code.

```python
RULES = [
    ('"type": "disabled"',   "error"),
    ('"type": "any"',        "error"),
    ('"type": "tool"',       "error"),
    ("computer_20251124",    "error"),
    ("content[0].text",      "warning"),
    ("max_tokens",           "warning"),
    ("fast-mode-2026-02-01", "info"),
]
```

**Errors mark settings that Claude Fable 5.2 answers with a 400.**

- *Disabled thinking.* Adaptive thinking, where the model determines how much to reason, is permanent on Claude Fable 5.2, so `thinking: {type: "disabled"}` fails at all effort levels. Claude Opus 5 permitted it up to `high`. The fix is to delete the field and use lower effort to curb token spend.
- *Forced tool choice.* Inside `tool_choice`, both `any` and `tool` are rejected, although Claude Opus 5 accepts them.
- *Old computer use tool.* Claude Opus 5 accepts `computer_20251124` with its beta header. Claude Fable 5.2 and Claude Mythos 5.2 refuse it on all platforms but Amazon Bedrock, so the rule is skipped for Bedrock-only code. The fix is `computer_toolset_20260801` plus an agent loop updated for the toolset.

**Warnings apply to workloads that ran without thinking.** Position zero is unreliable because `thinking` blocks lead the content, so blocks must be selected by `type`. The `max_tokens` value now has to fit thinking as well as response text.

**Info marks something harmless.** The header belongs to Claude Opus 5's research-preview fast mode. Claude Fable 5.2 supports `speed: "fast"` without it in Messages API requests on the Claude API, and leaving it in breaks nothing.